The community marketplace and the official marketplace are two places that Claude Code plugins come from. A plugin appears on the community marketplace because its author sent it to Anthropic. The official marketplace is curated on its own separate track. A listing does not make a plugin trusted, so users should install plugins and add marketplaces only from sources they truly trust, and should check what a plugin actually does before turning it on.